**Same request, two cache outcomes**

Picture one conversation with thinking enabled, extended by an ordinary user message that carries no tool result. Sent to Claude Haiku 4.5, an older Haiku, an Opus before 4.5 or a Sonnet before 4.6, it loses its cached thinking blocks, and everything past the first removed block is no longer cached. Sent to Claude Haiku 5.5, Sonnet 4.6 or newer, or Opus 4.5 or newer (Claude Opus 5.6 among them), it keeps a valid messages cache on the Claude API. The difference is default preservation of previous-turn thinking blocks, which only the newer group has.